What should a brand-new sync job send as its "since" time when it has never run? A developer on a veterinary clinic scheduling assistant considered hard-coding today's date before fetching Anthropic's cases.

The Safety Cases API (in beta, part of the Compliance API) needs no starting value. A Safety Case gives the team 7 calendar days to respond, so the job checks regularly and follows this pattern:

1. On the first run, leave `updated_at[gte]` out.
2. Store the largest `updated_at` among the Safety Cases read.
3. On each later run, send that stored value as `updated_at[gte]`.
4. Write every result by `id`, replacing any stored copy.

The last step matters because overlap is normal. The API also returns Safety Cases slightly older than the time sent, and it returns a Safety Case again when it closes or gets a Safety Notice, a message from Anthropic.